**Q: Why does a citation in my social studies lesson name only an archive and collection, with no link?**

Anthropic's `k12-lesson-plan-creation` skill allows a full URL in a citation only when Claude verified during that session that it resolves. Otherwise the citation is supposed to name the archive and collection and nothing more. Call numbers and catalog IDs fall under the same rule and appear only when verified. Claude is told to confirm sources with web search before using them, if it has web search. Procurement details, search tips and alternate locations are deliberately left out, on the skill's reasoning that they don't help a teacher mid-prep.